Photos pile up fast in an insurance-claims assistant, so the backend drops older images, shrinks stale tool output, and cuts the oldest turns after a context-length error. The team is adopting Claude Opus 5.5, which has preserved thinking: the Claude API compares the conversation as sent with what each `thinking` block's `signature` recorded, and a rewrite loses later reasoning (`drop_block`) or fails the request (`error`).

Any code path that shortens, summarizes, reorders or rewrites messages already sent needs reading. The history-management suspects are sliding windows, keep-last-N, client-side summaries, "micro-compaction" of old tool results, media caps, and context-length recovery after an error. This assistant has three of the six. The API's own threshold compaction and context editing never count as edits, because the check looks at the conversation as the client sent it.